The iubenda plugin for Claude, a Claude marketplace plugin for privacy policies and cookie banners, has five create tools and five delete tools. Each delete tool matches a create tool by carrying the same name after the prefix:

```
create_site                    delete_site
create_privacy_cookie_policy   delete_privacy_cookie_policy
create_terms_conditions        delete_terms_conditions
create_cookie_solution         delete_cookie_solution
create_site_pcp_service        delete_site_pcp_service
```

The plugin's listing adds that Claude asks before anything final or permanent, such as deleting a site.